Before recommending a connection to her colleagues at a design studio, an IT generalist named Hana likes to know how large it is and which areas it reaches. The studio wants to use its Process Street data from Claude, so she checks the inventory.

The Process Street integration for Claude lists 24 tools on the Claude marketplace. They cover workflows, workflow runs, tasks, data sets, form fields, approvals and users. Sorted by name, seven concern workflows and workflow runs (for example `createWorkflowRun`), six concern tasks (`getTask`), five concern data sets (`listDataSetRecords`) and four concern form fields (`listFormFields`). The last two are `listApprovals` and `listUsers`. Each tool name begins with one of five verbs: assign, create, delete, get or list.